**Turning a Python function into an MCP prompt**

A Python Model Context Protocol (MCP) server makes a prompt available to clients through a function whose return value is formatted messages, ready to go to the AI model. Clients can then request that prompt at any time and supply arguments for its variables. What marks the function as a prompt definition, such as a "format" prompt for documents, is the `@mcp.prompt` decorator placed on it.